Browser profile choice limits which accounts are within Claude's reach when it works through the beta browser toolset in the Anthropic Python or TypeScript SDK. The profile should be signed out of every account whose data or actions you wouldn't hand to Claude. Arrange this before the driver, the class that operates the browser, touches anything but a throwaway browser. Pair it with a URL policy, because the SDK checks no URL without one.